**Self-check exercises: streaming from the Claude API in Python**

Try each exercise before reading its answer. All of them use the Anthropic Python SDK.

**Exercise 1.** Given a synchronous `client`, print a story from Claude Opus 5.6 as it is generated.

*Answer.* Open the streaming helper as a context manager and read `text_stream`, its source of incremental text.

```python
with client.messages.stream(
    model="claude-opus-5-6",
    max_tokens=64000,
    messages=[{"role": "user", "content": "Write a story"}]
) as stream:
    for text in stream.text_stream:
        print(text, end="", flush=True)
```

**Exercise 2.** Convert that code for an async program. What changes?

*Answer.* Three things change: the client becomes an async client, `with` becomes `async with`, and `for` becomes `async for`. The arguments stay as they were.

```python
async with async_client.messages.stream(
    model="claude-opus-5-6",
    max_tokens=64000,
    messages=[{"role": "user", "content": "Write a story"}]
) as stream:
    async for text in stream.text_stream:
        print(text, end="", flush=True)
```

**Exercise 3.** Neither request passes `thinking`. Which thinking mode applies?

*Answer.* Adaptive thinking applies. On Opus 5+ and Sonnet 5+, Claude Opus 5.6 among them, omitting the parameter entirely gives the mode that `thinking: {type: "adaptive"}` selects.

**Exercise 4.** A script only counts event types, never looks at the finished message, and should use less memory. Which call suits it, and what does it give up?

*Answer.* `client.messages.create(..., stream=True)` suits it, because it supplies just the raw event iterator with lower memory use. The cost is that the final message isn't accumulated. The `messages.stream()` helper stays the recommended choice when these conditions don't hold.